**I blocked a sensitivity label, yet Claude still listed a blocked file's name. I thought blocked items vanished completely?**

They don't always. With Microsoft Purview label blocking in the Microsoft 365 connector (Claude Enterprise plans), search drops a blocked item only once Microsoft's search index holds its label. Before that, a search can return a blocked file's name, or a blocked email's subject, sender, recipients, and date.

Folder listings differ by service. Mail folder lists omit blocked email, along with email whose label the connector can't determine. SharePoint and OneDrive folder lists keep showing a blocked file's name, size, modified time, and link. Reading the blocked file or email itself is still refused.